Working fluently with AI involves going around a short circuit repeatedly: state the request, read the model's response, pick out which parts are useful, and restate the request with more precision. Each judgment about a response shapes the next request. Claude Academy's "AI Fluency for K-12 Educators" course names this tight cycle the Description-Discernment loop, after its two skills: describing what is wanted and discerning the value of what comes back.